# Reference guide: where is my Claude Code prompt cache?

Prompt caching for Claude Code happens server-side, in the infrastructure that serves your model. How you authenticate determines which infrastructure that is.

| How you connect | Where the cache lives |
| - | - |
| API key, Claude subscription, or Claude Platform on AWS | Anthropic's infrastructure, accessed through the Claude API |
| Amazon Bedrock or Google Cloud's Agent Platform | Your cloud provider's serving infrastructure |
| Microsoft Foundry, Hosted on Azure deployment | Azure infrastructure |
| Microsoft Foundry, Hosted on Anthropic deployment | Anthropic's infrastructure |
| Custom `ANTHROPIC_BASE_URL` or LLM gateway | Wherever your requests are forwarded |

Claude Platform on AWS and Amazon Bedrock fall in different rows. The first caches in Anthropic's infrastructure, and the second caches in the cloud provider's. For Microsoft Foundry, the provider name is not enough, and you need to know the deployment's hosting option. In the last row, the gateway decides more than location, since whether caching works at all depends on it. In every location, cache entries expire after a period of inactivity.

## Does the provider affect mid-conversation system context?

During a conversation, Claude Code appends system context such as file-change notices. It marks this block for caching on every provider and connection. The exception is when `CLAUDE_CODE_DISABLE_EXPERIMENTAL_BETAS` is set, which causes the block to be sent uncached.

When you connect at the provider's own endpoint, Amazon Bedrock, its Mantle endpoint, Google Cloud's Agent Platform and Microsoft Foundry all cache this block just as the Claude API does.